**The agent was working in a repository, so my plan is to extract the saved workspace archive from our self-hosted Claude Managed Agents restore into my projects folder and run `git status`. Any problem?**

Two problems. An agent wrote those `/workspace` files, so treat them as untrusted. Extract them into an empty directory instead of your projects folder, and don't run `git` there. The rule covers indirect calls as well, such as an editor or a shell prompt that runs `git` for you.

Before unpacking anything, confirm that the copy captured what you expected by listing the archive's contents. For a Docker Compose export, that looks like this:

```bash
tar -tf "workspace-$session.tar"
```

On Kubernetes, the file to check is `"$SANDBOX.tar"`.